Nadia, a finance analyst, used to click approve again and again whenever Claude worked through a spreadsheet she attached in Chat. After an update to her company's third-party (3P) deployment of Claude Desktop, the prompts were gone, and a colleague who liked following each step asked their administrator to restore them.

Claude Desktop v2.110.0 (2026-09-15) made this change for 3P deployments. Chat stopped asking for approval when Claude hands back a file it produced. With advanced file analysis on (`chatAdvancedFileAnalysisEnabled`), it also stopped asking at each step of analyzing an attached file. This matched Cowork, and connector actions still ask. To keep the per-step prompt, the administrator adds this entry to `builtinToolPolicy`:

```json
"Bash": "ask"
```

The entry keeps the prompt in both Chat and Cowork.